**What does Anthropic actually hold on to when I cache a prompt through `/v1/messages`, and for how long?**

Two things are held: KV (key-value) cache representations of the cached content and cryptographic hashes of it. Both stay in memory for the cache's time to live (TTL), a minimum of 5 minutes by default or 1 hour with the extended option, and are promptly, though not immediately, deleted after expiry. Your prompts and Claude's outputs are not stored, unless a model's own data retention requirements apply or storage is needed to comply with law or combat misuse.

Prompt caching on the `/v1/messages` endpoint is eligible for zero data retention (ZDR), in both its automatic and explicit forms. Restrictions apply to Covered Models.